Attempt routing in the runner of a Claude API eval turns on one question: did the attempt yield output that can be scored? If it did not, the attempt is written to the `errors.jsonl` sidecar together with a failure class. If it did, it becomes a row in `results.jsonl` that carries `stop_reason`. Such a row also gets `status: truncated` when the response reached the `max_tokens` limit.